# Is it time to stop dropping thinking?

Check the conversation's history: if no invalid thinking blocks remain in it, the Claude API has nothing left to discard and the setting can go. Until then, two situations justify dropping blocks that fail preserved thinking's prefix check. One is an existing conversation carrying a change that's being fixed, and the other is a deliberate drop such as after your own summary. Covering up an edit your code repeats is not among them. The setting in question is `thinking.block_binding.prefix_mismatch_behavior: "drop_block"`, which needs the beta `thinking-binding-controls-2026-08-01`.